**Why MCP tunnel tokens travel through a secrets manager**

Both tokens for a Claude Enterprise MCP tunnel carry a warning, and the Owner passes them to the engineer via the organization's secrets manager. One token can change which certificate authorities (CAs) the tunnel has, by adding or revoking them: that is the setup token. The other lets whichever tunnel client presents it receive any of the tunnel's requests: that is the connect token. Neither is shown a second time after creation.